**My understanding is that a summary for procurement can skip the liability cap discussion. Does the commercial-legal plugin see it that way too, and what about a department head?**

It does. The audience table in the stakeholder-summary skill, from Anthropic's claude-for-legal repository, lists liability cap structure as something procurement doesn't care about. What procurement does care about, according to the table, is price, renewal mechanics and approval routing. A department head, identified in the table as the budget owner, has a different list: whether their team can use the product, what happens if it breaks, and cost. Indemnity scope is what the table says a department head doesn't care about.